A communications officer at a regional museum has a board meeting on Thursday and needs to report how the recent member emails went. He wants the numbers and also a reminder of what each email looked like.

The Campaign Monitor plugin for Claude covers both. Campaign Monitor is a marketing platform for creating, sending and measuring campaigns, and with the plugin connected he can type a request such as "Summarise my last four campaigns and tell me what's working." For any campaign that has been sent, the plugin reports four measures: opens, clicks, bounces and unsubscribes. Alongside those figures it provides the content that went out and a screenshot of it, so he can set the results of each mailing next to the email that produced them.